A solo founder who operates an agent with nothing but scripts, `ant` and the Console has a legitimate and complete setup. That terminal-only route is one of three ways to talk to an agent on Claude Managed Agents, next to an internal surface and a productized one. Choosing among them is kept apart from building the worker agent: the answer comes from interview question Q8 and goes into the version plan NEXT-DIRECTIONS. This separation is part of Anthropic's launch-your-agent skill for Claude Code.